Payment for a Claude plan bought in a mobile app is managed on the mobile device itself. If the subscription and its payment sit on an iOS device, the Pro, Max, or Ultra plan was started in Claude for iOS. An Android device takes that role for a Pro, Max, or Ultra plan started in Claude for Android. This device-side handling applies to people who signed up through one of the two mobile apps.